Verification by Anthropic, through a program like the Cyber Verification Program, is required before an organization can use three of the models in the Message Batches API price table. The route to access is an application to whichever program covers the intended use. Their batch cost mirrors the Claude Fable version with the same number: $5 input and $25 output per million tokens for versions 5 and 5.1, and $4 and $20 for version 5.2. These limited-availability models are Claude Mythos 5, Claude Mythos 5.1 and Claude Mythos 5.2.